**Do MCP tools return a plain string? I'm writing the parser for `tools/call` results.**

Expect an array, not a string. A Model Context Protocol (MCP) `tools/call` result has a `content` field holding an array of content objects, which allows rich responses in multiple formats such as text, images and resources. Even a text-only answer arrives as an object in that array:

```json
{
  "jsonrpc": "2.0",
  "id": 3,
  "result": {
    "resultType": "complete",
    "content": [
      {
        "type": "text",
        "text": "Current weather in San Francisco: 68°F, partly cloudy with light winds from the west at 8 mph. Humidity: 65%"
      }
    ],
    "_meta": {
      "io.modelcontextprotocol/serverInfo": {
        "name": "example-server",
        "version": "1.0.0"
      }
    }
  }
}
```

Here the single object's `type` is `text`, and `_meta` identifies the server.